**Preparing wider access in advance**

Permissions that responders will need during an outage can be arranged before any outage happens. In Claude Enterprise, a custom role defines that broader access and a group carries the role. When an incident opens, granting the access comes down to adding the responder to the group, and they stay a member only as long as the incident lasts. In the Spend Limits API's workflow for temporary incident raises, this pre-provisioned group is the incident-responders group.